A travel-planning chatbot in Go shows Claude's answer live and also lets Claude look up train times. Its developer wrote her own machinery: rebuild each message from its pieces, notice when Claude asks for a lookup, and run the matching function. It has become the largest part of her codebase.

The Anthropic Go SDK has a streaming tool runner, in beta, that takes over this work. A tool is a function that Claude can call, such as her timetable lookup. The runner from `client.Beta.Messages.NewToolRunnerStreaming` builds each message and runs its tool calls, while the events still reach her code for display.

```go
// tools is a []anthropic.BetaTool; params is a BetaMessageNewParams
runner := client.Beta.Messages.NewToolRunnerStreaming(tools, anthropic.BetaToolRunnerParams{BetaMessageNewParams: params, MaxIterations: 5})
```

She iterates over `runner.AllStreaming(ctx)` to receive the events and removes her message-building and dispatch code. Since the feature is beta, it lives under `client.Beta.Messages`.